**An incomplete MCP tool description: `find_available_rooms`**

Consider `find_available_rooms`, a tool on a company's MCP server for booking meeting rooms, described only as "Find rooms that are available for one hour and seat enough people." The tool doesn't check equipment, and its `hour` input uses a 24-hour clock, but neither fact is written down. Asked for a room with a projector at 2 p.m., Claude has to guess. It could offer a room with no projector and send `hour` as 2, which the tool takes as two in the morning. No error message warns Claude about either mistake.